**Q: Rust + Claude Models on Google Cloud (Anthropic managed): separate crate?**

No separate crate is needed. Support is a feature named `google-cloud` on the `anthropic` crate, so turn it on when adding the dependency:

```bash
cargo add anthropic --features google-cloud
```

Build the client with `from_env()`:

```rust
let client = anthropic::platforms::google_cloud::Client::from_env()?;
```

Note the spelling: the Cargo feature uses a hyphen (`google-cloud`), and the module path uses an underscore (`google_cloud`). The trailing `?` propagates an error if construction fails. The resulting client calls the Anthropic-operated Claude API through your Google Cloud project. This Rust client is in beta, so use the latest release of the `anthropic` crate.